An IT administrator supports developers on mixed hardware. After a permissions change went wrong, her Mac users immediately reported a Claude Code warning about unsaved messages, while her Windows users saw it only later. She suspects two separate faults.

The gap is expected. Claude Code times the `Transcript writes are failing` warning, which means it can't write the conversation transcript to disk, according to the kind of error. It appears on the first failure for conditions that don't clear on their own: a full disk, an exceeded disk quota, a read-only filesystem, a path over the filesystem's length limit, or a permission error on macOS and Linux. For most other errors, it appears after repeated failures spanning at least a minute. Permission errors on Windows belong to that second group, which explains the delay her Windows users saw.